**Q: Our admin confirmed that managed settings block plugins in `.claude/skills/`. I still need this one in Claude Code, hooks and agents included. What are my options?**

There are two routes. The lasting one is to add the plugin to a marketplace that your organization allows and install it from that marketplace, which loads the whole plugin.

For a single session, start Claude Code from your shell with the `--plugin-dir` flag and the path to the plugin folder:

```bash
claude --plugin-dir ./.claude/skills/my-plugin
```

The plugin then loads for that session only. This second route fails if your administrator has turned off the `--plugin-dir` flag too, which leaves the allowed marketplace as the way in.